The sentence supports in the math worksheet outline of Anthropic's `k12-lesson-differentiation` skill are two fill-in frames printed under the Vocabulary heading. They appear on the Group A, Group B and Group C worksheets alike, introduced by a bold line:

```markdown
**You can use these sentence supports:**
- "I know ____ and ____. The part I don't know is ____."
- "My strategy was ______ because ______."
```

The first frame separates known information from the unknown part, and the second asks for a strategy together with a reason.